**Worked example: an offer for a bookkeeper, routed by job-post-builder**

Suppose the owner of a fictional company, Alder Street Bakery, is hiring a bookkeeper with the job-post-builder skill from Anthropic's Small Business plugin and has chosen DocuSign. The offer letter has been uploaded in the browser, and the skill's instructions now have Claude fill in the envelope, the DocuSign item that holds the letter, its recipients and its signature fields.

The owner has not yet given the candidate's details, so Claude is to ask for a name and an email address. The candidate, Maria, is then added under Recipients with the role "Signer". Whether the owner wants a copy is unclear, and the skill says to ask in that case; on a yes, the sender is added as a CC recipient.

The subject line follows the pattern `Offer of Employment — [Role Title] at [Company Name]`, which here becomes:

```
Offer of Employment — Bookkeeper at Alder Street Bakery
```

The skill calls for a warm two-line message using the candidate's first name and covering three points. One version would read: "Maria, we are pleased to extend this offer. Please review and sign when you can, and questions are welcome."

At the bottom of the letter, on the candidate acceptance line, Claude places a Signature field and a Date Signed field. It saves the envelope as a draft without sending, gives the owner the draft link, and asks them to check the signature placement and confirm in the conversation when ready to send.

Had both the browser flow and the skill's email fallback failed, the `.docx` on disk would still count as a complete outcome. Claude would report that the routing did not happen and hand the owner the file.